**Q: The remote MCP server I added to Claude Code wants an OAuth login. Where do I actually log in?**

For an HTTP or SSE Model Context Protocol (MCP) server that uses OAuth 2.0, Claude Code offers two routes. Inside an interactive session, run `/mcp` and sign in from there. From your shell, run the login command with the server's name:

```bash
claude mcp login <name>
```

Two exceptions apply. Some servers need pre-configured OAuth credentials before you can sign in, so those have to be set up first. Some Anthropic-hosted connectors are connected on claude.ai instead of through either Claude Code route.